**Can a folder name be trusted?**

Sofia evaluates third-party components for a software consultancy. She notices that a Model Context Protocol (MCP) extension shows its maturity through the folder that holds its specification, and she is doubtful. Anyone with write access can move a file, so what stops a maintainer from labelling unfinished work as settled?

SEP-3392, "Extension Lifecycle" (created 2026-09-25, Final), addresses that gap. An extension enters `specification/beta/` or `specification/stable/` only through a pull request that a Core Maintainer approves. As a result, an extension cannot display a stage that no SEP has granted.

The approval exists because moving a directory takes only write access, whereas renaming a repository takes administrator access. For her report, Sofia can read placement in either of those two directories as a stage backed by a SEP and a Core Maintainer's approval.